A call to `client.Beta.Sessions.New` is the Go SDK's way to start a Claude Managed Agents session. The agent and the environment it references must both have been created already. Go SDK 2.16.0 and earlier name the agent field `OfBetaManagedAgentsAgents`. The minimal version pins an agent version, sets a title and enables async tools.

```go
session, err := client.Beta.Sessions.New(ctx, anthropic.BetaSessionNewParams{
    Agent: anthropic.BetaSessionNewParamsAgentUnion{
        OfBetaManagedAgentsAgent: &anthropic.BetaManagedAgentsAgentParams{
            ID:      agent.ID,
            Version: anthropic.Int(agent.Version),
        },
    },
    EnvironmentID: environment.ID,
    Title:         anthropic.String("Quickstart session"),
    AsyncTools: anthropic.BetaManagedAgentsSessionAsyncToolsParamsUnion{
        OfEnabled: &anthropic.BetaManagedAgentsSessionAsyncToolsEnabledParams{},
    },
})
```